Connecting an agent in the Claude Managed Agents beta to the MCP server at `https://api.githubcopilot.com/mcp/` takes one small object. It states the type `url`, gives the address, and assigns a name that no other server on that agent uses, such as `github`:

```json
{ "type": "url", "name": "github", "url": "https://api.githubcopilot.com/mcp/" }
```

That object is placed in the agent's `mcp_servers` array when sending CreateAgent, which is `client.beta.agents.create` in the Python and TypeScript SDKs.